**Learning when an MCP resource has changed**

A client may need to know when data such as `calendar://events/2027-06` changes on a Model Context Protocol (MCP) server. The signal arrives as a `notifications/resources/updated` message, sent each time one of the watched resources changes, over a stream of update notifications. To open that stream under protocol version 2026-07-28, the client puts the resource URIs in a filter named `resourceSubscriptions` and sends it in a `subscriptions/listen` request. A server signals support for this through `"subscribe": true` in its `resources` capability.